**Worked example: finding your place from "Lesson 7 of 13"**

A learner opens a Claude Academy page labelled "Lesson 7 of 13" in the course "AI Capabilities and Limitations". The lesson is "Try It Out: Knowledge", and it takes 5 minutes. She wants to know what came before it and what is left.

Counting from the start explains the number. The "Getting started" section supplies the first three lessons:

1. Intro to AI Capabilities and Limitations
2. What We Mean by AI
3. How AI Gets Its Character

The core topic sections come next. Each one pairs a lesson named after its topic with a "Try It Out" lesson, so each adds two to the count:

4. Next Token Prediction
5. Try It Out: Next Token Prediction
6. Knowledge
7. Try It Out: Knowledge

Lesson 7 is therefore the second half of the Knowledge section. Its previous lesson is "Knowledge", and its next lesson is "Working Memory".

Subtracting seven from 13 leaves six lessons after this one. Two core sections remain, Working Memory and Steerability, with two lessons each:

8. Working Memory
9. Try It Out: Working Memory
10. Steerability
11. Try It Out: Steerability

Lessons 12 and 13 close the course. Once the learner has spent her 5 minutes on "Try It Out: Knowledge", she has passed through two of the four core topics and has the Course Quiz and completion badge ahead of her after the remaining lessons.